**Code review: upgrading an agent from Claude Fable 5 to Claude Fable 5.1**

The pull request changes one line of a Python configuration module:

```python
# before
MODEL = "claude-fable-5"
# after
MODEL = "claude-fable-5-1"
```

**Comment 1: the motivation holds.** Claude Fable 5.1 is stronger than Claude Fable 5 at long-running agentic coding, knowledge work with documents, spreadsheets and slides, multistep research, vision, long-context retrieval and computer use. It also adds per-message `effort`, turn-scoped `clear_at` system messages, progress updates through `thinking.display: "updates"`, and content provenance. Tier and per-token price stay at $10 / $50 per million tokens, and cache reads fall from $1 to $0.25.

**Comment 2: audit three breaking changes before merging.** A `tool_choice` of `any` or `tool` now returns a 400. Thinking blocks, which carry the model's reasoning, are bound to the model that produced them. Editing earlier turns invalidates those blocks ("preserved thinking").

**Comment 3: a passing test proves little about edited history.** On Claude Fable 5.1 an edited conversation might or might not get a 400, and enforcement scope is decided per model. On Bedrock and Vertex the error applies to accounts and projects whose first use of Claude there was on or after August 31, 2026; earlier ones might or might not see it. The opt-in controls beta is available on the Claude API, Claude Platform on AWS, Bedrock and Vertex, with Foundry unconfirmed.

**Comment 4: consider the target.** Claude Fable 5.1 is the previous Fable. It is still served, with 1M context by default and 128K maximum output, but `claude-fable-5-2` is the preferred choice for new work.